Kwame pulls the history of his writing assistant's saved preferences and sees that the text is missing from every entry. He suspects the notes were wiped.

Nothing was lost. On the Claude API's beta List Memory Versions endpoint, the `view` query parameter controls whether each version includes its `content`, and list operations default to `basic`. A request with no `view` therefore returns entries with fields like these:

```json
"content": null,
"content_sha256": "ba7936d94c84d948a2232088f78228f175df6a8353b2d5bc9228eee5794a0024",
"content_size_bytes": 28,
"path": "/preferences/formatting.md"
```

For a version that is neither redacted nor deleted, the hash, the size and the path are still filled in, so Kwame can tell that this version holds 28 bytes. To read the text, he adds `view=full`, which limits a page to at most 20 versions. Even then, `content` stays `null` on deleted and redacted versions.